The Agent SDK receives a `ClaudeAgentOptions` object, while a participant in a breakout of the Python workshop `anthropics/agent-sdk-workshop` edits `config.py`. One step sits between them and turns the configuration into those options: the function `_build_options()`, found in `_shared/agent_base.py`. Anyone who went through the workshop's guided demo has met the pattern in its flip-a-switch form, as `build_options()` in `01-guided-demo/agent.py`. The breakout function generalizes it so that an agent is assembled from components, and reading both functions next to each other makes the relationship visible.